# Comparing `external_key` and `external_storage` webhook events

Organization webhooks (beta, Claude API) carry two pairs of failure and recovery events with similar names. One pair concerns customer-managed encryption keys, called external keys in the Admin API. The other concerns customer-owned storage buckets, called External Storage.

**What starts them differs.** `external_key.failed` and `external_key.recovered` begin only with a real refusal from your key management service (KMS). `external_storage.failed` follows a bucket failing Anthropic's daily check, and `external_storage.recovered` follows a passing check after that failure event was sent. Nothing but the daily check produces the storage pair.

**Neither pair can be fired on demand.** There is no test event for keys and none for buckets.

**The ID prefix tells you the resource.** In both families `data` has `type`, `id`, and `organization_id`.

| Family | `data.id` identifies | Prefix |
| --- | --- | --- |
| `external_key` | the key | `ekey_` |
| `external_storage` | the bucket | `estrg_` |

**Neither payload lists workspaces.** A key event leaves them out because several workspaces can use one key. A storage event omits the workspaces that use the bucket, and it also gives no cause for the failure.

**The timestamp means the same thing in both.** `created_at` is when Anthropic first tried to send the event. Don't record it as the time that a key failed or recovered, or as the time that a bucket check ran. Parse it with code that accepts fractional seconds, as in `2026-12-02T06:41:19.305127Z`.